**Null and "0" in `estimated_overage_spend` and `attributed_list_price`**

`estimated_overage_spend` and `attributed_list_price` are both null in a Get Skill Usage response (`GET /v1/organizations/analytics/skills`, Claude API, Claude Enterprise plan, `read:analytics` scope) when spend reporting is not enabled for the organization. They are also null on `office_agent` product cuts dated before 2026-06-18, the start of Office Agent attribution data. The string "0" has a different meaning. For `estimated_overage_spend` it says that no overage spend was attributed, and for `attributed_list_price` it says that attributable usage existed but none was attributed to this skill.